To make an imbalance between inbound and outbound traffic visible, Claude draws both directions together on a single panel in matching units, bytes/s or requests/s. Several boundaries, for example a region pair and a third-party API, are handled with one panel per boundary. This layout is the ingress/egress graph specified in `references/charts.md` of claude-tag-oncall, the oncall plugin for @Claude Tag.